To view its perimeter the way an attacker's reconnaissance does, an organization can look up its own domains and IP ranges in a publicly searchable index of internet-wide scans. Cloud assets need no new inventory tool, because native ones are already available, and the effort goes into running queries against them. GCP Asset Inventory, Azure Resource Graph and AWS Config are the three that Anthropic lists in its guidance "Preparing your security program for AI-accelerated offense."